# Plugin `allowed-tools` under managed-only permission rules in Claude Code

The skills and commands in a Claude Code plugin can pre-approve tools through a frontmatter field named `allowed-tools`. An administrator who turns on the `allowManagedPermissionRulesOnly` setting changes what developers experience: they can get permission prompts for the very tools that field pre-approves. The direct remedy for an organization's own plugins is to declare their marketplace (the catalog that they are installed from) in the managed `extraKnownMarketplaces` setting, which exempts the field in that marketplace's plugins.

From Claude Code v2.1.284 on, the setting covers `allowed-tools` in plugins from all sources but four.

**Marketplaces in managed settings.** A marketplace qualifies when `extraKnownMarketplaces` declares it or a `strictKnownMarketplaces` allowlist entry matches it. A match through `hostPattern` or `pathPattern` doesn't qualify, and neither do entries that an embedding host supplies as parent settings.

**The organization's claude.ai marketplaces.** This means one that the organization added or a default marketplace that claude.ai hosts itself. The developer must be signed in to that organization; an `extraKnownMarketplaces` entry is optional. A marketplace of a member's own uploads is excluded.

**Anthropic.** Built-in plugins are exempt, as is an official marketplace registered from Anthropic's GitHub organization without a `ref` or `path` field. Cloud sessions add synced plugins that claude.ai marks as official.

**Session-only plugins.** A plugin loaded with the `--plugin-dir` flag is one example. The Claude Desktop and `anthropic-skills` cases are exceptions to this category. An administrator who wants to block the flag turns on `disableSideloadFlags`.